Sofia's team makes a note-taking product with its own phone app. From their panel in Claude, an MCP App belonging to their Connectors Directory connector, they want an "Open in app" button that jumps directly to a note in that native app.

A custom URI scheme entry in the listing's **Allowed link URIs** field fits this. It can be written with or without the colon, as `example-app` or `example-app:`, and it matches any URL whose scheme is `example-app:`. Such URLs are typically deep links into the developer's native mobile or desktop app, for instance:

```text
example-app://open/project/123
```

The button's click sends that URL in a `ui/open-link` request. One platform limit matters for Sofia's design: Claude Desktop doesn't open these custom-scheme links, so the panel shouldn't depend on them for users there.